**Can I bundle all my Claude API cost fixes into one pull request and test once at the end?**

Keep them apart. Give every cost lever (one cost-cutting change, such as adding prompt caching or lowering effort) its own diff. That way you can back out one change cleanly, and you know which change caused which effect. After applying a lever, re-run the eval that covers the class of traffic it touches, then look at pass rate and cost per task together. Compare against the last configuration you kept, not the original setup. The baseline is the reference only for the first lever; if you keep that one, the second lever is measured against the configuration that includes it.